**Our export job skipped files whenever the Compliance API returned a 400 about `claude_gen_file_id`, and it never logged which ones. How do we recover them?**

Export the chats again, then download whatever files you're missing. That was Anthropic's instruction in the December 28, 2026 release notes for anyone who hit the 400 `Invalid claude_gen_file_id format` error and didn't keep the IDs. Teams that did keep them can simply retry those IDs.

The error came from a bug, present until December 11, 2026, in which the Claude Compliance API's generated-file download and metadata endpoints rejected IDs starting with `claude_file_`. As of the December 28 notes, those endpoints accept every ID in a chat message's `generated_files` array, so your integration needs no change.